### What to return when a refund has no approval

"Terse one. Claude Messages API, async tools. Claude calls my refund tool, nobody has approved it yet. Throw, queue or answer?"

Answer the call with a failed result. Async tools let Claude keep working while a slow call, such as an approval request, is marked `status: "running"`, so the refund call can come early. A guarded design is an `issue_refund` tool whose only input is the refund's ID. The function behind it looks up the approval of that refund, and when there is none, it returns a `tool_result` with `status: "failed"`. A block can't have both `status` and `is_error`, so if an SDK helper sets `is_error` for you, build that block yourself without the helper.